**`leftArrowOpensAgents`**

`leftArrowOpensAgents` is the Claude Code setting, found in `/config`, that lets you turn off the `←` shortcut for switching sessions. With the shortcut active, pressing `←` on an empty prompt in a session you started in that terminal moves the session to the background and opens agent view with its row selected. Agent view is the research-preview screen, also opened with `claude agents`, that lists background sessions.